**We've got Claude sorting support tickets into queues. The obvious ones go fine, but the odd ones get misrouted. What should we add to the prompt?**

Add examples of the edge cases. An answer judged correct in the Claude Cookbook's retrieval augmented generation (RAG) guide (July 2, 2024) states that giving Claude examples of edge cases improves its routing of support tickets. It named four kinds:

- implicit requests
- emotional prioritization
- intent versus routing
- issue prioritization

That answer came from a recorded run in which Claude 3 Haiku generated responses and Claude 3.5 Sonnet graded them. The judge found that it shared the reference answer's core message, that examples help Claude handle edge cases in ticket routing, and counted the four categories as added detail that contradicted nothing.